**Can a Claude API webhook tell me when an environment changes?**

*Hi all! I keep a little internal list of the environments my team uses with the Claude API, and it keeps going stale. Are there webhook events I could use to notice changes, and how would I tell which environment they mean?*

There are. The Claude API's beta webhooks include four environment event types: `environment.created`, `environment.updated`, `environment.archived` and `environment.deleted`. You'll find the name in `data.type` of the payload. To tell which environment is involved, read `environment_id`, a string holding the ID of the environment that triggered the event, which all four types carry. The data also has `organization_id` and `workspace_id`. Skip the `id` inside `data`, because it is deprecated in favor of `environment_id`.